Mateo, a graduate student in a protein crystallography group, saved his structure-analysis steps as a skill in Claude Science. A skill stores a pipeline so that others can run the same steps on their own data. His principal investigator, an Owner on the group's Claude Team plan, writes that she wants everyone to have it and that the next move is his.

A member of a Team or Enterprise organization publishes their own skill or plugin by opening it and selecting **Publish to org**. Mateo does that from his skill. The Owner can add it for everyone only after he has published it. She should already have checked that **Publishing** is set to **Open** or **Requires review** in **Organization settings > Policy**. If review is required, she approves his request, and then she sets **Default access** on the published copy.